Fast mode makes some Claude models respond significantly faster with the same quality, at a higher cost per token. In Claude Desktop on third-party (3P), it is available in Code sessions from version 20.10192.0. Users turn it on themselves, but only for models that the administrator has marked. A model is marked by setting `supportsFastMode` to `true` on its entry in `inferenceModels`, the list that fills the model picker. The provider must also offer fast mode for that model.